A recipe app that receives messages in Italian, Korean and Yoruba can send each of them to Claude and have Claude reply in the same language. What determines coverage is the writing: most world languages encoded in standard Unicode characters work for both input and generated output. The app's builders should not expect equal quality in all three, because performance varies by language. It is especially strong for widely spoken languages and remains meaningful for those with fewer digital resources. Claude Platform calls this capability multilingual support, and every Claude model has it.